**`client.organization.rbacRoles.permissions.list`**

In the Anthropic TypeScript SDK, `client.organization.rbacRoles.permissions.list(rbacRoleID, { ...params })` lists the permissions that belong to one RBAC (role-based access control) role in an organization. The role's ID comes first and a params object comes second. The call maps to GET /v1/organizations/rbac_roles/{rbac_role_id}/permissions, and its return type is `RBACRolePermissionsPageCursor`.

```ts
// Returns RBACRolePermissionsPageCursor
const permissions = await client.organization.rbacRoles.permissions.list(rbacRoleID, { ...params });
```